A product manager who is not a lawyer has been asked to sign off that a policy fix is complete. He has not spoken to counsel and does not know what to bring to the meeting.

The regulatory-legal plugin in Anthropic's claude-for-legal repository covers this case. Its gap-surfacer skill asks a non-lawyer whether an attorney has reviewed the matter before a gap is closed or compliance is certified. If the answer is no, it supplies a brief to take to one. The brief has six parts:

- the gap itself: the requirement, its source, and what the policy diff (the comparison of the regulation against company policy) found
- what the proposed resolution does and does not cover
- any residual gap or ambiguity
- open questions and what is unresolved
- what could go wrong
- what to ask the attorney

He brings the brief to counsel, and the gap stays unclosed until he gives an explicit yes.